Ravi runs operations for a twenty-person company. An agent already produces his weekly vendor report, but he still copies the link into the team's Slack by hand and then opens Asana to make a task so that someone reviews it. He wants the agent to finish those last two steps itself.

In Claude Managed Agents, agents connect to outside services such as Slack and Asana through MCP servers. MCP is the building block that provides these connections. With MCP servers for both services available to the agent, a single run can end by posting the report link to Slack and creating the review task in Asana. The report reaches the team and has a follow-up task attached before stand-up, with no copying on Ravi's part.